The Batch API takes 50% off both input and output tokens for Claude Mythos 5, the model available to organizations verified through Anthropic's verification programs. The discount is measured against the base prices of $10 per million input tokens and $50 per million output tokens, so batched requests work out to $5 and $25 per million tokens respectively.